**Questions and answers on the core principles of the lbo-model skill**

*What is the skill for?*
The lbo-model skill sits under the model-builder agent plugin in anthropics/financial-services, a GitHub repository from Anthropic. It is meant for completing LBO (Leveraged Buyout) model templates in Excel, whether for a private equity transaction, deal materials, or an investment committee presentation. Its work consists of filling in formulas, validating calculations, and applying professional formatting standards that adapt to any template structure.

*May Claude calculate a figure in Python and paste in the result?*
No. Every calculation must be an Excel formula, because the model has to be dynamic and update when inputs change. The skill contrasts two openpyxl lines:

```python
cell.value = "=B5*B6"   # formula string: correct
cell.value = 1250       # computed result: not allowed
```

For the same reason, formulas reference the appropriate cells, and a number that should come from another cell is never typed in.

*Are outflows negative or positive?*
The skill sets no fixed answer. Templates differ, with some using negative numbers for outflows and some using positive ones. Claude is told to follow the template's sign convention and remain consistent throughout.

*Does the user see the model only when it is finished?*
The skill requires the opposite. Claude completes one section fully, shows what was built, runs the verification checks for that section, and waits for the user's confirmation before moving on.

*Why not build everything first and review once?*
Each later section rests on earlier ones. The skill's own illustration is a mistake in Sources & Uses: if it is caught only after the returns are built, it means rework everywhere.